**We call the Claude Skills API on both AWS and Google Cloud. Which logs do I enable on each to see who's making requests?**

Each platform uses its cloud provider's logging, which you have to turn on:

- **Claude Platform on AWS:** enable AWS CloudTrail data events.
- **Claude Models on Google Cloud (Anthropic managed):** enable Data Access logs in Cloud Audit Logs.

The Google Cloud logs have a gap: they can miss actions taken in the Claude Console. To cover those, turn on the Compliance API and read its Activity Feed, which records the creation and deletion of Skills and Skill versions. Enable it ahead of time, since operations performed while the Compliance API is off are never recorded and can't be recovered.